A corporate trainer asks his team's developer for sessions where attendees arrive muted, the call is recorded to the cloud, and a colleague is named as a backup host. The developer needs the option names and the kind of value each one takes.

These options belong in the `settings` object of a Zoom create-meeting request. The scheduled-meeting example in the Zoom plugin, a partner-built Claude plugin in anthropics/knowledge-work-plugins, shows eight of them:

```json
"settings": {
  "host_video": true,
  "participant_video": false,
  "join_before_host": false,
  "waiting_room": true,
  "mute_upon_entry": true,
  "approval_type": 2,
  "auto_recording": "cloud",
  "alternative_hosts": "alt.host@example.com"
}
```

The first five, from `host_video` through `mute_upon_entry`, are booleans. `approval_type` is a number. `auto_recording` is the string `"cloud"`, not a boolean, and `alternative_hosts` is an email address written as a string.